**Q: Possible `action` values on `parent_organization_centralized_management_organization_updated`? Writing a switch statement for the Claude Compliance API feed.**

There are six values, and each describes how the organization's approval of its parent's Centralized Management setup changed:

- `approval_withdrawn`
- `approved`
- `force_included`
- `joined`
- `reminder_sent`
- `unspecified`

This activity comes from `GET /v1/compliance/activities`. Your switch should include a branch for `unspecified`, since it belongs to the enum like the other five. Keep in mind that this activity type covers reminders to the organization's administrators as well as approval changes, which is why `reminder_sent` is on the list. Take care not to confuse `force_included` here with `force_approved`, which is an action on a different type, `parent_organization_centralized_management_setup_updated`.